Suppose a billing program receives lines such as "2 widgets at $150.00 each" and "1 setup fee at $200.00". A person reads them easily, but the program needs a description, a quantity and a unit price as distinct values. Converting loose text of this kind into readable fields is a data extraction task. On the Claude API, the developer names the fields in a JSON schema, sends it with the text, and gets a response that follows the schema. The feature that does this is structured outputs.